# Design note: what the `AnthropicGoogleCloud` client does for you

Claude Models on Google Cloud (Anthropic managed) is the Claude API, operated by Anthropic, with access handled by Google Cloud. A request to it departs from a Claude API request in three places.

| Aspect | On Anthropic managed |
|---|---|
| Base URL | It is project-scoped and replaces `https://api.anthropic.com`. |
| Authentication | A Google access token goes in an `Authorization: Bearer` header. Don't send `x-api-key`. |
| Workspace | The workspace ID sits in the URL. Don't send `anthropic-workspace-id`. |

The Python SDK's `AnthropicGoogleCloud` client absorbs all three. From your project, location and workspace ID it assembles a base URL of this shape:

```
https://claude.googleapis.com/v1/projects/{project}/locations/global/workspaces/{workspace}/invoke
```

It also resolves your Google credentials without help, which is why a complete request shows no URL, token or header:

```python
from anthropic import AnthropicGoogleCloud

client = AnthropicGoogleCloud()
message = client.messages.create(
    model="claude-opus-5-5",
    max_tokens=1024,
    messages=[{"role": "user", "content": "Hello, Claude"}],
)
print(message)
```

Claude's answer arrives in the message's `content`.

This arrangement explains why Claude API samples port with two edits. A sample that begins with `import anthropic` and creates `anthropic.Anthropic()` gets `from anthropic import AnthropicGoogleCloud` and `AnthropicGoogleCloud()` in their place. The `messages.create` call is untouched, model ID included, since model IDs are shared with the Claude API. One limit remains: the swap can't make an unsupported feature work, and a sample that uses such a feature won't run on this service.